Years ago, Darnell's platform team wrote a start-up script that always runs a pinned copy of Claude Code they had installed themselves. Now a game studio's developers try coding in the desktop app, and they get a card about the launcher in place of a working session.

Claude Desktop on 3P can start Code sessions through a corporate launcher, the organization's own program for starting Claude Code, but it accepts only certain Claude Code versions. If the launcher runs a version that Claude Desktop doesn't accept, the session doesn't start and Claude Desktop shows a card. Two examples are `Your organization's launcher started a different Claude Code version` and `Your organization's launcher didn't start Claude Code`. Darnell should change the launcher so that it runs the Claude Code engine at the path Claude Desktop passes to it, and not another copy of Claude Code.